**Model selection with `gateway_api_format: bedrock` or `vertex`**

`gateway_api_format: bedrock` and `gateway_api_format: vertex` are the two native pass-through formats for an LLM gateway serving the Claude for M365 Office add-ins. Under either format, the add-in does not call `GET /v1/models`. It relies on a built-in model list and sends test requests until one model responds. Discovery through `GET /v1/models` belongs to the `anthropic` format.